**Q: What's a "handle" in MCP?**

In the MCP (Model Context Protocol) specification, a handle is an ID that an MCP server gives Claude when a tool creates a record, such as an event or a shopping cart. Claude hands the ID back in later tool calls so the server can find that record.

Think of a coat check: you hand over your coat, get a ticket, and later return the ticket so the attendant can find the coat. On a room booking server, `create_event` saves a new event and gives Claude an ID for it. When the person asks to add a room, Claude calls `add_room` with that ID, and the server finds the event. Handles let a server keep state even though the current version of MCP has no sessions.